By trial and error, a developer on a wedding-planning app has been sending test messages from the terminal and noting which fields come back, hoping to work out the response layout for a parsing script.

There is a documented answer. Every API resource that the `ant` CLI exposes is described in the Claude API reference, which covers endpoint-specific parameters, request fields and response schemas, meaning the structure of what each endpoint returns. The entry for `ant messages create` is at https://platform.claude.com/docs/en/api/cli/messages/create.

The reference gives the request fields to supply, whether through flags or a JSON or YAML document on stdin. It also gives the response fields to select with `--transform`, the flag that filters a response using a GJSON path. For a quick local look at flags and parameters, this works too:

```bash
ant messages create --help
```